Cancellation is the orderly way to end a self-hosted worker in Claude Managed Agents (beta), the process that claims sessions from your environment's work queue. If a session is running at that moment, the worker shuts it down before it exits, the same shutdown it performs when that session is stopped. Killing the process skips this teardown completely, and any memory edits that had not yet synced to the memory store are lost.